Priya ran her design studio alone on Claude's Ultra plan and got a monthly balance for her API scripts. After hiring two people she switched to a Team plan, and she assumed the balance would simply follow her.

It doesn't carry on automatically. The monthly API credits for the Claude Platform depend on a link between a plan and a Claude Console organization, and moving from Max or Ultra to Team ends the Max or Ultra link. The team's credits need a new claim, which a Team Owner or Primary Owner can make once the Team plan has been active for seven days. That person opens Organization settings > Billing on claude.ai, selects "Link organization" in the API credits section, and chooses a Console organization. They also need the Owner, Admin, or Billing role in that Console organization.